An MCP server hosted inside a private network can be connected to Claude without opening any inbound ports. Claude Platform does this over a connection that is outbound-only. A team that keeps its MCP servers on an internal network and wants Claude connected to them would use the feature called MCP tunnels.